**While testing retrieval for my Claude RAG app I started looking at cosine similarity scores. I thought 0 was the lowest possible, meaning "total opposite." Am I reading this wrong?**

Yes, the scale extends below zero. Cosine similarity, the cosine of the angle between two embedding vectors, ranges from -1 to 1:

- 1.0 means the vectors point in exactly the same direction, so the texts are very similar.
- 0.0 means the vectors are perpendicular, so the texts are unrelated.
- -1.0 means the vectors point in opposite directions, so the texts are very different.

A score of 0 therefore signals "unrelated," not "opposite." In a retrieval-augmented generation (RAG) pipeline, the vector database uses this score to pick the stored chunk closest to the user's query, so a chunk scoring 0.983 is a better match than one scoring 0.398.